Just-in-time (JIT) provisioning is restricted while a domain of a Claude parent organization has more than one identity provider. During that time, an organization can't switch to JIT, and an organization with JIT on can't join the parent. A domain with several identity providers is called a split domain, and the feature is in beta for parent organizations enrolled in centralized management, on Enterprise plans and Claude Platform.